Everything in a grant-application assistant worked until the team added web browsing. Now requests fail with an `invalid_request_error`, though the new tool entry is only one line. The cause is in the shared HTTP client, which attaches `fine-grained-tool-streaming-2025-05-14` to all calls.

The Claude API rejects that beta header when it is used with client toolsets. These are `browser_toolset_20260801` and `computer_toolset_20260801`, entries that declare a fixed set of Anthropic-defined member tools for the application to run. The fix is to drop the header from requests that declare either toolset, and neither toolset needs a beta header of its own.

Streaming itself still works. When the assistant streams a response, each member's `input` arrives as one complete `input_json_delta`, so the team's handler for member calls receives the parameters whole and has no fragments to stitch together.